**I'm an Owner on our Claude Enterprise account, and the Analytics API option is missing from Organization settings > API. Are my permissions messed up?**

Nothing is wrong with them. The Analytics API, which gives Claude Enterprise organizations programmatic access to the analytics dashboard's usage and engagement metrics, isn't shown to Owners or Admins on the Organization settings > API page at all. That's the intended behavior and not a permissions error. Enabling the API and creating keys are reserved for the organization's Primary Owner. Ask that person to turn on Analytics API under APIs, then click "+Create key" under Keys and select the `read:analytics` scope.